When a contractor finished a project at an architecture studio, the studio cut off the key that his rendering machine used. A week later it issued a key to a new machine. Then the studio restored a database backup that predates both events, and the admin wants to know which machine has access.

A database restore of self-hosted Claude Managed Agents reverts the environment keys, which are the keys that workers authenticate with. Two effects follow:

- Keys revoked after the backup work again, so the contractor's key is valid and must be revoked a second time.
- Keys created after the backup are gone, so the new machine's key no longer exists.

The `cma-server-admin` tool in the old archive handles the repair. `list-keys` shows each environment's keys, `revoke-key` revokes a key again, and `mint-key` issues a replacement for the studio's own workers.